Coordinate targeting is the fallback in Claude's browser use tool (`browser_toolset_20260801`) for content that the accessibility tree doesn't describe. Canvas-rendered interfaces, embedded video or remote-desktop surfaces, heavily virtualized lists and elements inside cross-origin iframes often have no useful node. There, Claude on supported models such as `claude-opus-5-5` works from `screenshot` and `zoom` images and clicks by viewport `x` and `y`. Your application is responsible for resolving which frame a given coordinate lands in.